# Test fixtures for labels nobody read

A car rental company's developer is writing unit tests for a service that allows or denies uploads to Claude by document classification. She needs sample inputs for every case where the classification was never looked up or the lookup stopped partway.

Inference hooks (Claude Enterprise organizations only) report these cases in the file frame that beta file checks send to the AI security server. `sensitivity_labels.type` is `not_checked`. Anthropic waits 1 second for Microsoft Purview labels, and a read that runs out of time gives:

```json
{
  "type": "not_checked",
  "reason": "time_limit"
}
```

Two more fixtures cover the other named reasons. `failed` means the read failed, Anthropic skipped it, or Anthropic couldn't rely on the answer. `not_supported` means the upload route doesn't read labels. A fourth fixture sets `reason` to `null`, used when no other reason fits.